Clinical professors who want to know which students might need support can scan the communications logs of their cases for five warning signs. These are unanswered client calls or emails, missed follow-ups (a due date that no later entry resolves), outgoing messages that may not be in the language of a client noted as non-English, a client growing frustrated or distressed across entries, and long gaps in contact on an active case. The supervision tool that runs this scan is `/client-comms-log --patterns`, from the legal-clinic plugin in Anthropic's anthropics/claude-for-legal repository.